**The webhook channel example for Claude Code uses Bun. We're a Node shop. Are we stuck installing Bun?**

Node is fine. Building a Claude Code channel, an MCP server that pushes events into a Claude Code session, has just one hard requirement: the `@modelcontextprotocol/sdk` package running on a Node.js-compatible runtime. Bun, Node and Deno all work.

The webhook example picks Bun for its built-in HTTP server and TypeScript support, which keeps the server to a single file. That is a convenience and not a condition of the channel contract, so your team can write the same channel on Node or Deno. Channels are in research preview, and Team and Enterprise organizations need to enable them explicitly.